`skills/triage/references/runner-infra.md` is a file in Anthropic's GitHub repository anthropics/oncall-kit. It is a worked example of a triage reference for failures in CI runner infrastructure, the machines and scheduling that run CI jobs. Everything in it is fictional and set in the kit's invented "webshop-CI" universe. The real version comes from the Mine phase of `oncall-setup`, which drafts it from a team's own incident history. A team whose on-call does not have this failure class is told to delete the file.